Asking the Claude API to keep thinking for 3 turns does not guarantee three finished turns that each hold thinking. The assistant turn now in progress takes one place in the count, and a turn without any thinking blocks takes a place as well. This is how N is counted in `{"type": "thinking_turns", "value": N}`, the `keep` setting of `clear_thinking_20251015` in the context editing beta.